Three kinds of thing have a removal tool listed for Claude when it works in Shortcut: epics, iterations and workspace tokens. An epic corresponds to `delete_epic`, an iteration to `delete_iteration`, and a workspace token to `delete_workspace_token`. The three names come from the tools shown for the Shortcut plugin on its page in the Claude marketplace.